Say a Claude API response includes a property named `secretProperty` that appears nowhere in the API's documentation. Getting at it from the Anthropic Java SDK takes two statements. The first collects the response's undocumented properties into a `Map<String, JsonValue>`, and the second looks up the key.

```java
import com.anthropic.core.JsonValue;
import java.util.Map;

Map<String, JsonValue> additionalProperties = client
    .messages()
    .create(params)
    ._additionalProperties();

JsonValue secretPropertyValue = additionalProperties.get("secretProperty");
```

The lookup gives a `com.anthropic.core.JsonValue`, and the method that supplies the map is `_additionalProperties()`. An `AnthropicClient` named `client` sends the request described by `params`, a `MessageCreateParams`.